Rafael, an indie game developer, talks to his playtesters on Discord and uses Telegram on his own phone. He keeps two terminals open with two Claude Code sessions, one for each chat app, and neither session sees the other's messages.

One session can take both. The `--channels` flag selects which channels a Claude Code session enables, a channel being an MCP server that pushes events such as chat messages into the running session. The flag accepts several plugins, separated by spaces. With both plugins installed and configured with their bot tokens, Rafael exits Claude Code and restarts it like this:

```bash
claude --channels plugin:telegram@claude-plugins-official plugin:discord@claude-plugins-official
```

Channels are in research preview and require a claude.ai login or a Console API key. They are not available on Amazon Bedrock, Google Cloud's Agent Platform, or Microsoft Foundry, and Team and Enterprise organizations must explicitly enable them.